To shorten downtime, a developer at an architecture studio plans to rename databases while agents keep drafting floor-plan notes. His deployment is self-hosted Claude Managed Agents on Kubernetes, and several sessions started after the backup hold drafts in `/workspace` that he has not copied yet.

That shortcut puts those drafts at risk. If anything is still running when the restored database is swapped in, sessions created since the backup can lose their files before he gets to copy them.

Shut everything down first, in this order. Begin with the dispatcher, the component that manages sandboxes, and end the sandbox pods in every environment. Stop the servers next. Only after both stages does he rename the current database to `<database>_upgraded` and give `<database>_restored` the original name.